A recruiter who has a proposed offer in hand may want to see how it measures up against the company's own comp bands (its compensation ranges). In Claude Cowork, that benchmark is available as a ready-made skill once the Human Resources plugin is added. The skill to run for it is `/comp-analysis`.